# Checklist: before you point an Anthropic Terraform configuration at a different organization

Use this list when a configuration for the Anthropic Terraform provider already manages resources on the Claude API and someone proposes changing its `organization_id`.

**☐ Match the credentials to the new ID.** The provider verifies, ahead of every plan and apply, that its credentials belong to the pinned organization. If they don't, it refuses to continue, and its message offers two fixes: use credentials for that organization or update `organization_id`.

**☐ Don't rely on an error to catch the switch.** The provider can stop with `Resource belongs to another organization`. That stop isn't guaranteed, because the plan may show a resource being created again.

**☐ Inspect every create action.** When an existing resource shows up as a fresh create and you apply the plan, the original ends up outside Terraform. Decide what should happen to each original before approving.

**☐ Expect deletion protection if you clean up first.** Some resource types have it, and it is on unless you turn it off. While it is on, `terraform destroy` stops with an error and does not archive or delete the resource.

**☐ Handle encryption keys separately.** Destroying an `anthropic_external_key` deletes the key configuration only if no workspace uses the key. Archiving the workspace doesn't clear that condition, since archived workspaces still count, and attaching the key to a workspace can't be undone. When the goal is to stop managing the key, replace the resource with a `removed` block that includes `lifecycle { destroy = false }`.